To track feedback per line, a diff review playground gives each diff line a unique identifier and keeps comment text under that key, as in `const comments = {}; // { lineId: commentText }`. Moving to another line first removes the `selected` class from the earlier line and the `active` class from the open comment box, and only afterwards runs:

```javascript
lineEl.classList.add('selected');
document.getElementById(`comment-box-${lineId}`).classList.add('active');
```

The function responsible is `selectLine(lineId, lineEl)`, defined in the diff review template of the playground skill in the anthropics/claude-plugins-official repository.